A freelance developer using Claude Code has not signed in to claude.ai and wants the cloud-based review of her changes. She also works in remote sessions and has noticed that Claude Code stopped suggesting the loop command there.

Both points trace to Claude Code 2.1.172. In that release, `/code-review` began keeping the `ultra` option visible when the user isn't signed in to claude.ai. The option comes with an explanation that the cloud review requires a claude.ai account, so she can see it exists but needs that account to use it.

The same release stopped promoting `/loop` in remote sessions. The reason is that pending loops don't keep the container alive in those sessions, so she shouldn't count on a waiting loop to hold her remote container open.